A developer who wants to study the `multiagent` and `event_deltas` features of Claude Managed Agents in a notebook, rather than in a runnable app, can still do so in anthropics/claude-cookbooks. The road trip planner app that uses those features now lives in claude-quickstarts, but the cookbooks repository kept notebook demos that treat the same two features. Their file names are:

```
CMA_coordinate_specialist_team.ipynb
CMA_watch_subagents_live.ipynb
```